Which npm package lets a TypeScript server talk to Claude when everything must run through the company's AWS account? A developer adding trail suggestions to a hiking guide site is stuck on that question.

For Claude in Amazon Bedrock on the `bedrock-mantle` endpoint, the TypeScript SDK support ships as a Bedrock-specific package:

```bash
npm install @anthropic-ai/bedrock-sdk
```

It exports the `AnthropicBedrockMantle` class, whose constructor accepts the region as `awsRegion`:

```typescript
import { AnthropicBedrockMantle } from "@anthropic-ai/bedrock-sdk";

const client = new AnthropicBedrockMantle({ awsRegion: "us-east-1" });

const message = await client.messages.create({
  model: "anthropic.claude-opus-5-5",
  max_tokens: 1024,
  messages: [{ role: "user", content: "What should I pack for a rainy day hike?" }]
});

const textBlock = message.content.find((block) => block.type === "text");
if (textBlock) {
  console.log(textBlock.text);
}
```

The call to `messages.create` is awaited and takes `model`, `max_tokens` and `messages`. Afterwards, `find` returns the first content block of type `"text"`, and the `if` check confirms that one was found before its `text` is printed.